**An explanation nobody scored**

Consider an eval case that tells the model to explain its answer, paired with a scorer that reads just the final number: the requested explanation counts for nothing. Or consider a case asking for "at least three" items, scored as a pass only for more than three, so a compliant reply of three is failed. In both, doing what was asked is punished. The mismatch is called prompt-grader drift, and checking prompt-grader agreement catches it in a Claude eval.